**I need my server to schedule Zoom meetings, change them later and clean them up afterwards. Does the Zoom plugin have a worked example, and in what language?**

It does. The file you want is `examples/meeting-lifecycle.md` in the `build-zoom-rest-api-app` skill, the Zoom REST API reference of the partner-built Zoom plugin in Anthropic's knowledge-work-plugins repository. It walks through the Create → Update → Start → End → Delete flow, with full CRUD (create, read, update, delete) examples in curl and Node.js, and it includes webhook event integration.

For creating and managing meetings, the skill lists this example second of three files. Before it comes `concepts/api-architecture.md` for the base URL and time formats, and after it comes `references/meetings.md` for all endpoints, meeting types and settings.